**Tracing a permission that appeared on a role**

When a role turns out to hold an unexpected permission, the Claude Compliance API splits the investigation in two. Past changes to permissions and past role assignments are found in the Activity Feed by querying its role-based access control (RBAC) activity types, for instance `rbac_role_permission_added` and `rbac_role_assigned`. Confirming what the role is granted right now is the job of a separate call, List Compliance Role Permissions.